The beta header `output-300k-2026-03-24` raises the output ceiling to 300k tokens on the Message Batches API. The supported models are Claude Opus 5.5, Claude Opus 5, Claude Sonnet 5.5, Claude Sonnet 5, Claude Haiku 5.5, Claude Opus 4.8, Claude Opus 4.7, Claude Opus 4.6, and Claude Sonnet 4.6. The feature is in beta, and it does not change the synchronous Messages API limit, which is 128K tokens for Claude Opus 4.8.